Three weeks into running a nonprofit's fundraising program, a new director has a list of frustrations: he cannot tell what changed since the last board call, who first claimed a donor had pledged, or which promises are still open. His organization keeps its meetings in Grain. The listing for Meeting Memory by Grain, a plugin in the Claude marketplace, names six things it lets users do: catch up on what changed, find the source behind a claim or decision, recover commitments, prepare for meetings, spot patterns across conversations, and draft evidence-backed briefs, updates and emails. Each of his three frustrations matches one of those uses. Catching up covers the board call, source-finding covers the pledge claim, and recovering commitments covers the open promises.